**Q: I'm writing a switch over the outcome of each request in a Claude API Message Batch. So far I have success and error. Is that all of them?**

There are four cases, not two. On each line of the `.jsonl` file from `GET /v1/messages/batches/{message_batch_id}/results`, `result.type` is one of `"succeeded"`, `"errored"`, `"canceled"` or `"expired"`. Note the exact strings, including the single "l" in `"canceled"`. The last two mean that processing of the request was not attempted. In Python, with `item` as one parsed line:

```python
kind = item["result"]["type"]
if kind == "succeeded":
    print(item["result"]["message"])
elif kind == "errored":
    print(item["result"]["error"])
elif kind in ("canceled", "expired"):
    print(item["custom_id"], "was not attempted:", kind)
```